The developer of a podcast show-notes generator wrote code to glue two halves together. When `claude-sonnet-5-5` refused partway through an episode summary, she expected the replacement model to pick up at the next paragraph. It began the summary from its opening line.

That is how a takeover works with Resumable Messages, in beta on the Claude API under the `resumption-2026-10-08` header. A `fallback` block comes ahead of the output from the model that takes over a refused turn. Refused text that has no tool result after it isn't shown to that model, which starts the text again after the `fallback` block. Her summary involved no tool results, so all of it was restarted.

The gluing code should go. Her app should show the version written after the `fallback` block and hide the earlier copy, while `messages` still carries every complete block as received.